Removing Claude's Microsoft 365 connector and adding it back usually won't free a Team or Enterprise organization from confirming each use of the 11 limited Outlook, Calendar and Teams tools, because the original install date is usually kept. What counts is a first installation after November 9, 2026. Such an organization lets its admins choose Always allow, Always ask or Blocked per tool, and after an admin picks Always allow, every user may pick it too. Organizations with HIPAA enabled don't qualify. This is the first-time-install exception to the connector's Always allow limit.